**How do I get from a Safety Case to the actual prompt and response?**

*First week reviewing Enterprise Frontier Safeguards cases. The JSON lists message IDs, but where is the conversation itself?*

It's in a Transcript file, and `transcripts[].object_key` gives its location in your Case bucket. The key points under `transcripts/flagged/`, as here:

```text
transcripts/flagged/4da8b33b-8235-3151-ffb5-1e5cc2230505/MESSAGE_SOURCE_PUBLIC_API_SAMPLING_CALL-msg_01XFDUDYJgAACzvnptvVoYEL.json
```

That folder is the workspace's UUID, which differs from the `wrkspc_` ID in the case's `workspace_id` field. It's `default` when the messages name no workspace. Expect gaps in this beta feature: `object_key` is `null` if Anthropic kept no copy, and even with a key, the object can be absent from the bucket.